The stream loop of a Claude Managed Agents client, the `for await` over a session's live events, can finish before the turn does. It has two early exits. The stream may throw, or the server may end a quiet stream without any error. The proper exits are the two terminal breaks: `session.status_terminated`, or `session.status_idle` with a `stop_reason.type` other than `requires_action`. If neither break was reached, the client repeats the whole routine: open the stream, read history with `events.list()`, and dedupe on event ID while tailing the stream.